Priya runs IT for a logistics company and has just moved her team's Claude Code configuration out of files on laptops and into the Enterprise Admin Console, the web console that administers Claude Code in the terminal and in VS Code once developers sign in to the organization. She wants proof that a pilot developer's terminal is picking it up.

Claude Code's `/status` command gives her that proof. She asks one signed-in developer to start `claude` in a terminal and run `/status`. In the output, the **Setting sources** row lists where the session's settings come from, and it should include `Enterprise managed settings (remote)`. Priya shouldn't look for the console's own name there, because `Enterprise managed settings (remote)` is the label that Claude Code uses for the settings saved in the Enterprise Admin Console.